A veterinary researcher already chats with an AI assistant about her field and finds it good at explanations. She asks a colleague why she would need anything more specialized for her sequencing study.

Anthropic's answer, in describing Claude Science, is that general AI assistants can discuss and write about scientific topics but typically cannot run a pipeline, navigate scientific databases, orchestrate cluster jobs or keep track of what happened in a previous session. Claude Science, by contrast, manages compute environments, generates interactive artifacts and saves provenance, the record of how a result was made, on every result. For her study, the difference Anthropic draws is between talking about an analysis and having it run, with its code and environment recorded.